# Choosing an authentication option for a Claude for Government connector

A connector in Claude for Government links Claude to a Model Context Protocol (MCP) server, a service that publishes tools Claude can call. Its **Authentication** setting determines how Claude proves who it is to that server. Work through these questions in order.

**Does the server need any sign-in?**
If it does not, choose **None**. Should the server ask for sign-in anyway, Claude Desktop lets each member sign in.

**Does the server expect one fixed header on every request?**
Choose **Header (shared secret)**. It sends the same header, for example an authorization token, each time. The value is stored securely, and after saving it appears only as `••••`. Keep in mind that the masking applies to the display: every member's app receives the value.

**Does the server's sign-in provider let apps register themselves?**
That capability is called dynamic client registration, and it calls for **OAuth (members sign in)**. Each member signs in the first time they use the connector, and their tokens remain on their own machine.

**Does the provider have you create an app and copy its client ID?**
Choose **OAuth (pre-registered app)**. Members still sign in individually, but they do so through an app you registered with the provider beforehand.

| Server situation | Option |
|---|---|
| No sign-in needed | None |
| Fixed header on each request | Header (shared secret) |
| Provider supports dynamic client registration | OAuth (members sign in) |
| Provider issues a client ID for an app you create | OAuth (pre-registered app) |

**One limit to check before choosing OAuth:** neither OAuth option stores a secret. When the sign-in provider requires a client secret, members can't connect to that server.